To keep critical evaluation in the loop, any Claude lesson should end with a "now question it" step, known as a Discernment check. Before that close, the lesson reinforces the product's gateway behavior (its signature move) and introduces features relevant to the learners. This holds for short team sessions as much as for formal modules. Across a whole program, the signature move comes first, learners then progress through options for shaping output (the Description spectrum), and Discernment returns throughout. That sequence is Anthropic's three-step curriculum model for Claude training.